**Counting tokens with a summarize parameter left in the request**

Leaving `"compaction": {"type": "summarize"}` in a request sent only to count tokens normally has no effect, since the parameter for on-demand compaction (a Claude Messages API beta, header `compact-2026-09-04`) is disregarded there. A 400 error results in a single case: `messages` includes an async tool's `tool_result` block with `status: "running"` while `compaction` is set. A real compaction request fails the same way on that input. This ignore-with-one-exception behavior belongs to the Claude token counting endpoint.